**Q: The Claude Rearview Roadmap Review in December 2026 was just a rundown of launches with no demo or questions, right?**

No. Anthropic announced a format for "Claude Rearview Roadmap Review: December 2026," its live webinar set for December 17, 2026, that went beyond a list of launches. One launch was to get a full live demo showing how it works end to end, and the hour included 15 minutes of open Q&A. The demo covered a single launch rather than every one, while the session as a whole was the product team's look back at what had shipped.